A journal referee receives a colleague's run folder from an automated proof attempt and wants to find two things quickly: which claim was the main target, and whether anyone checked its proof.

Two tags in the claims ledger answer this. The math-proof plugin's siege skill (`/math-proof:siege`) has a judge sub-agent keep a numbered ledger, and its plan brief defines both tags. `[GOAL]` goes right after the status word on the line stating the headline goal:

```
PROVED: [GOAL] …
OPEN: [GOAL] …
```

`[AUDIT]` marks a PROVED line recording that a separate verify query, a question sent to an independent worker, checked a complete written proof chain. That line names the verify query's locator (its result file stem, for example `round2_q3`) and cites the `[GOAL]` entry it certifies by number, written as "entry N" or "#N". The judge tags lines as they arise.